**One routing rule for every deployment**

A team that upgrades conversations from Claude Opus 5 to Claude Fable 5.1 may wonder whether earlier reasoning carries over only on certain platforms. No per-platform table is needed: Claude Fable 5.1 reads Claude Opus 5's `thinking` blocks wherever both models are offered, including Amazon Bedrock and Microsoft Foundry. Account rules remain in force. The principle in preserved thinking is that model switches behave identically on every platform.